**Worked example: matching a project document's text to its metadata**

The Claude Compliance API reports a hash and a size for each project document, and both can be checked against the text. Suppose a document's entire text is the word `hello`.

First, fetch the text with the "Get project document content" endpoint, which returns detailed information for a specific document:

```
GET /v1/compliance/apps/projects/documents/{document_id}
```

The `DocumentRetrieveResponse` object has five fields: `id` (a tagged ID for the document), `content` (the text), `created_at` (a date-time creation timestamp), `filename` and `user`. Here `content` is `"hello"`.

Next, request the same path with `/metadata` appended. Three fields of the resulting `DocumentMetadataResponse` describe the content, shown here without the other fields:

```json
{
  "md5": "5d41402abc4b2a76b9719d911017c592",
  "mime_type": "text/plain",
  "size_bytes": 5
}
```

The `md5` field is the MD5 hash of the document content, computed over its UTF-8 encoding and written in lowercase hexadecimal. It matches the `content` field that the content endpoint returns, so encoding `"hello"` as UTF-8 and hashing it yields the value above.

The `size_bytes` field also refers to the UTF-8 encoding, so it counts bytes rather than characters. For `hello` both counts are 5. For `café` there are four characters but five bytes, because `é` takes two bytes in UTF-8, and `size_bytes` would be 5. The `mime_type` would not change between the two documents: the content is always plain text, so the value is always `"text/plain"`.